The environment config is the half of a Claude Managed Agents setup that describes the sandbox in which an agent runs. It is reusable across agents, so it is not tied to a single agent definition. Its counterpart, the agent config, holds the tools, skills, model and system prompt. A developer supplies both, and Anthropic provisions a sandboxed container for each session (one run of the agent) unless the environment is `self_hosted`, in which case the developer's own worker executes the tools.